Direct messages with Claude Tag work differently from shared channels. A DM runs on the user's individual claude.ai account, with that user's connectors, credentials and name on the result. Shared channels run under an agent identity, meaning Claude's own admin-configured accounts. Anthropic says this makes DMs the right place for tasks and tools that should never live in a channel, such as email drafts or software that only that user has a license for.